**`sandbox.failIfUnavailable` in hosted Claude Code sessions**

`sandbox.failIfUnavailable` is a Claude Code sandbox setting that stopped blocking three kinds of hosted session in Claude Code 2.1.325 (November 13, 2026). Claude Code on the web, cloud scheduled tasks and Cowork cloud sessions were changed to start even when it is set. The reason given was that the hosted container has no command sandbox.